# A Pairing Session on Numeric Bounds in the PHP SDK

Two developers are building a structured outputs model with the Anthropic PHP SDK for calls to Claude Opus 5.5 (`claude-opus-5-5`). Structured outputs is a stable Claude API feature that returns JSON matching a schema. Their file so far:

```php
use Anthropic\Lib\Attributes\Constrained;
use Anthropic\Lib\Concerns\StructuredOutputModelTrait;
use Anthropic\Lib\Contracts\StructuredOutputModel;

class Profile implements StructuredOutputModel
{
    use StructuredOutputModelTrait;

    #[Constrained(description: 'Age in years', minimum: 0, maximum: 150)]
    public int $age;
}
```

**Noor:** Why three imports for one small class?

**Tomas:** Each has its own job. We implement the `StructuredOutputModel` interface, we use `StructuredOutputModelTrait` inside the class, and `Constrained` is the attribute that adds rules to a property.

**Noor:** So the API now enforces an age between 0 and 150?

**Tomas:** No. The API doesn't enforce `minimum`, `maximum` or `multipleOf`. The SDK removes them from the schema it sends, appends them to the field's description and validates the response against them.

**Noor:** Then is the whole attribute handled on our side?

**Tomas:** Only part of it. `description` is sent in the schema, and the two bounds are added to its text. A single attribute can mix both kinds.

**Noor:** Give me the full split so I can note it.

**Tomas:** Sent in the schema and enforced by the API are `description`, `format`, `const`, `itemClass` and `minItems`, that last one with 0 or 1 only. Removed from the sent schema and validated by the SDK are `minimum`, `maximum`, `multipleOf`, `minLength` and `maxLength`.